A developer who knows the Claude API's Messages format may want to keep writing requests that way while AWS handles sign-in, billing and the security boundary through its own mechanisms. Amazon Bedrock has an endpoint for this combination, named `bedrock-mantle`, which exposes the Messages API at `/anthropic/v1/messages`. The product reached through that endpoint and path is called Claude in Amazon Bedrock.